**How do I check that the `mcp-publisher` archive my CI downloaded is genuine before unpacking it?**

Verify its Sigstore bundle with cosign, as the example GitHub Actions workflows for the MCP Registry (currently in preview) do. They install cosign with an action pinned to a commit SHA:

```yaml
- name: Install cosign
  uses: sigstore/cosign-installer@6f9f17788090df1f26f669e9d70d6ae9567deba6 # v4.1.2
```

Next, with `$archive` naming the downloaded tarball, `$archive.sigstore.json` its bundle, and `MCP_PUBLISHER_VERSION` the pinned release tag, they verify and then extract:

```bash
cosign verify-blob \
  --bundle "$archive.sigstore.json" \
  --certificate-identity "https://github.com/modelcontextprotocol/registry/.github/workflows/release.yml@refs/tags/${MCP_PUBLISHER_VERSION}" \
  --certificate-oidc-issuer "https://token.actions.githubusercontent.com" \
  "$archive"
tar xzf "$archive" mcp-publisher
```

Keep that order: verification comes before `tar`. The identity points at the registry's `release.yml` workflow for that tag, and the issuer is GitHub Actions' token service.